**Glossary: oversight terms in Todd Lohr's account of AI at KPMG**

Todd Lohr is KPMG US Vice Chair and Head of Client Technology & Innovation. The entries reflect his statements in an interview that Anthropic published on November 23, 2026.

**Adopt and secure at the same time.** This is Lohr's advice to leaders considering frontier models. They should define guardrails and put them in place so that they can move faster, while keeping deployment safe, secure, and aligned to business strategy. He expected some AI disruption in every industry he could think of, so "wait and see" is not likely sustainable for most organizations.

**Ambient listening.** This emerging healthcare capability can turn patient conversations directly into clinician notes. Physicians told KPMG it could give them back hours each day, and Lohr stressed that clinicians stay firmly in the loop. He cautioned that the same technology can create security and safety challenges, that some people will use it for nefarious reasons, and that the industry needs a responsible, safe, and secure deployment framework.

**Automated misuse review.** Part of Anthropic's Enterprise Frontier Safeguards, it continuously evaluates how AI systems are used and flags signs of serious misuse, which KPMG's team would review. Lohr said increasingly powerful and autonomous AI requires spotting potential misuse, emerging risks, and unintended outcomes at a scale beyond manual processes. KPMG regards it as a natural extension of Trusted AI and an enhancement to existing risk management. Lohr held that combining automated monitoring with KPMG human oversight, governance controls, and independent assurance is more resilient than any one approach alone.

**Trusted AI.** KPMG's framework is, per Lohr, foundational to how the firm innovates. Its elements include rigorous testing, ongoing monitoring, human oversight, and independent assurance, which help ensure that AI systems remain transparent, reliable, and aligned to their intended purpose.